# Decision tree: will US-only inference add 10 percent to a Claude bill?

US-only inference keeps the processing of Claude requests within the United States. Whether Anthropic's 1.1x price multiplier applies depends on the platform, then on the model or deployment type.

**Branch A: Amazon Bedrock or Claude Models on Google Cloud (Google managed).** Stop here. Partners operate these platforms and maintain independent regional pricing, so the answer is in the cloud provider's own price list.

**Branch B: Claude in Microsoft Foundry.** Look at the deployment type. For deployments hosted on Azure, US Data Zone Standard is the type that keeps inference inside the United States. It is the Foundry equivalent of `inference_geo: "us"` on the Claude API, and deployments of that type pay 1.1x.

**Branch C: the first-party Claude API, Claude Platform on AWS, or Claude Models on Google Cloud (Anthropic managed).** The multiplier is charged on all three. Continue with the model version.

- *Earlier than Claude 4.6, such as Claude Opus 4.5.* The `inference_geo` parameter is unsupported. Including it produces a 400 error, and these models always bill at standard prices.
- *Claude 4.6 or later, such as Claude Sonnet 4.6.* The parameter's value decides the price:

| Setting | Routing | Price |
| --- | --- | --- |
| `inference_geo: "global"` | Global, the default | Standard |
| `inference_geo: "us"` | US only | 1.1x |

As an illustration, Claude Sonnet 4.6 lists at $3 per million input tokens and $15 per million output tokens. On the Claude API with US-only inference, those become $3.30 and $16.50. A service that calls both Opus 4.5 and Sonnet 4.6 must send `inference_geo` only on the Sonnet 4.6 requests.